To tell the agent in a Claude Managed Agents session something like "Review the auth module", wrap the words in a text block and post them to the session as an event. TypeScript code does this by passing `session.id` and a list of events to `client.beta.sessions.events.send`, part of the SDK's beta namespace. The event that holds the text has the type `user.message`.

```typescript
await client.beta.sessions.events.send(session.id, {
  events: [
    { type: "user.message", content: [{ type: "text", text: "Review the auth module" }] },
  ],
});
```